Suppose a company gateway admits callers by token and passes their traffic on to the Claude API, which needs an API key. Each request should reach the Claude API with one credential, so stripping `Authorization` before the request is forwarded is the gateway's job. On the client side, version 2 of the Python `anthropic` SDK takes the gateway's token in `auth_token` and the key as an `X-Api-Key` entry in `default_headers`.

```python
client = Anthropic(auth_token=gateway_token, default_headers={"X-Api-Key": key})
```